An endpoint administrator inherits a Claude Desktop device profile written long ago and needs to know which setting names are out of date.

Claude Desktop v1.40609.0 (2026-08-27) deprecated five managed-configuration key names and accepted them until October 7, 2026, 12:00 PM Pacific Time. She should search the profile and rename each one:

- `inferenceGatewayHeaders` becomes `inferenceCustomHeaders`.
- `trustBootstrapLocalExec` becomes `trustBootstrapDelivery`.
- `enduserAttribution` becomes `endUserAttribution`, with a capital U.
- `isDxtEnabled` becomes `isDesktopExtensionEnabled`.
- `isDxtSignatureRequired` becomes `isDesktopExtensionSignatureRequired`.

After the cut-off, a renamed key's old name falls back to its fail-closed value or its default, so a value she set under an old name no longer takes effect as written.